**My organization** and **My organization (approved user profiles only)** are the two values of **Case review by** that pass verification for an Enterprise Frontier Safeguards (EFS) workspace on Claude Platform. To see the value, open the Workspaces page in the Claude Console at https://platform.claude.com/settings/workspaces and look at the workspace's side panel. The check is part of setting up an organization to offer EFS to customers.